**Q: Is there a console or log somewhere showing which thinking blocks got rejected, or do I have to capture it myself?**

Capture it yourself. On every platform serving Claude, the response is the only place the preserved-thinking result (whether replayed thinking still matches its history) is visible. Don't depend on the diagnosis header either: whether it is forwarded on a 200 is each platform's decision. If your platform doesn't offer the controls, the opt-in test of setting `drop_block` or `error` on replayed requests doesn't apply at all. In that case, handle a 400 from the check with strip-and-retry: remove the thinking and resend, record that you did so, and persist the stripped history.